Olamide is preparing next quarter's IT budget for a translation agency on a Claude Team plan. The security lead has asked to extend laptop threat monitoring into the sandbox where Claude Cowork runs code, and Olamide needs to know which invoices would change.

The request corresponds to the endpoint detection and response (EDR) sensor integration, which runs a vendor's sensor inside the Cowork virtual machine on each user's computer. It is in beta for Team and Enterprise plans on Claude Desktop. Anthropic doesn't charge extra for the integration during the beta.

A cost could still come from the security supplier, since the EDR vendor may charge for the sensor. Olamide should contact the vendor for pricing details. In the budget, the Anthropic line shows no added charge, with a note that this statement applies to the beta period.